Site foremen open a C# construction-scheduling app each morning and tap a button for a one-paragraph outlook: the day's weather and total crew hours. The developer wants that button to make one call and get back Claude's finished answer, with all tool use handled behind it.

In the C# SDK, the beta tool runner runs Claude's tool calls in a loop, and `await runner.RunUntilDoneAsync()` hands back the final message. The tools go in a second argument to `ToolRunner`, after the `MessageCreateParams`. Text is extracted from each content block with `TryPickText`. Both tools are defined earlier in the app:

```csharp
var client = new AnthropicClient();
var runner = client.Beta.Messages.ToolRunner(
    new MessageCreateParams
    {
        Model = Model.ClaudeOpus5_6,
        MaxTokens = 1024,
        Messages =
        [
            new BetaUserMessageParam { Content = "Weather in Tulsa, OK? And 64 + 48 hours?" },
        ],
    },
    [getWeatherTool, calculateSumTool]
);

var finalMessage = await runner.RunUntilDoneAsync();
foreach (var block in finalMessage.Content)
{
    if (block.TryPickText(out var textBlock))
    {
        Console.WriteLine(textBlock.Text);
    }
}
```